**`created_at` and `expires_at`**

`created_at` and `expires_at` are two timestamp fields on the `MessageBatch` object returned by the Claude Message Batches API (`POST /v1/messages/batches`). Both are RFC 3339 datetime strings, for example `"2024-08-20T18:37:24.100435Z"`. `created_at` records when the batch was created. `expires_at` gives the time at which the batch will expire and end processing, and that time is 24 hours after creation.